Non-lawyers who run a first-pass trademark triage are meant to receive the complete analysis. They get two documents together: a 1-page brief to bring to an attorney, and the full triage memo. Claude is told not to hold the analysis back from these users, even though it also warns them that the output is a research triage and not legal advice. This rule belongs to the non-lawyer gate of `/ip-legal:clearance`, a skill in the ip-legal plugin of Anthropic's claude-for-legal repository.